A helpdesk engineer at an insurance broker wants staff requests to hook outside tools up to Claude Enterprise to appear as tickets, with approve and deny buttons. Having found `read:connectors`, he asks for a matching `write:connectors` scope and can't find it in the list.

The Connectors API, which is in beta, names its write scope differently: `write:connector_requests`. On an Enterprise Admin API key, that scope approves and denies connector requests and sets and removes blocks. Its companion, `read:connectors`, reads the organization's connectors, what each custom role allows on them, the connector requests that members have made, and blocks.

The ticket integration needs the pair. Reading requests takes `read:connectors`, since `write:connector_requests` does not cover read endpoints, and acting on them takes the write scope. The primary owner selects both.